An engineer told that the company "has Claude through AWS Marketplace" should find out which product was purchased before planning API work. If the purchase is the Claude API platform, managed in the Claude Console and the AWS Console, it is Claude Platform on AWS. The other possibility is a plan for the chat product, administered at claude.ai, whose accounts and migration follow different rules. That second purchase, which is not an API platform, is Claude Enterprise procured through AWS Marketplace.